**`FileUnchanged` and `readResult` for older Read results (TypeScript Agent SDK)**

`FileUnchanged` is a type you declare yourself, and `readResult` is a small function that casts to it. Together they handle `Read` tool results produced by Claude Code before v2.1.317 when the app runs TypeScript Agent SDK v0.3.317 or later, where `FileReadOutput` no longer includes `"file_unchanged"`. Pass the function the user message that carries the Read result, then check the `type` of what it returns.

```typescript
import type { SDKUserMessage } from "@anthropic-ai/claude-agent-sdk";
import type { FileReadOutput } from "@anthropic-ai/claude-agent-sdk/sdk-tools";

type FileUnchanged = {
  type: "file_unchanged";
  file: { filePath: string };
  source?: "seeded";
};

function readResult(message: SDKUserMessage) {
  return message.tool_use_result as FileReadOutput | FileUnchanged;
}
```